A test coordinator at a streaming service has one tester out sick and needs to hand an unfinished check to Alice. He knows her email address by heart but has never seen the identifier the system uses for her account.

The address is enough. In TestDino's manual-run tools, the assignee is set through the field `updates.assigneeUserId`, and although the name mentions a user ID, the field can be given as either a user ID or an email address. The testdino-manual-runs skill, part of the TestDino plugin, includes a matching example request:

```text
assign TC-156 in RUN-12 to alice@example.com
```

Here `TC-156` is the case key and `RUN-12` is the manual run. The assignment itself is made with `update_run_test_case`, and the skill tells Claude to call `list_run_test_cases` first, as it should before changing any individual case in a run.